**`tunnel-setup` and `mcp-tunnel`: two Secrets, opposite handling**

`tunnel-setup` and `mcp-tunnel` are Secrets in a Helm install of a Claude Enterprise MCP tunnel, and repairs treat them in opposite ways. `tunnel-setup` holds the setup token and is deleted once setup passes. `mcp-tunnel` stays, on Argo CD as on Helm, because it can hold a certificate authority (CA) that is already on the tunnel, and setup keeps that CA. Docker Compose operators preserve `data/` for the same reason. On a research preview tunnel, these repair rules hold from release 3.0.0.